Before a Claude Enterprise admin turns Cowork off, for example while adopting Chat and Cowork unified, members should save a copy of any earlier Cowork task that ran on their computer and that they want to keep. The copy is a zip file holding the transcript, meant only for reference; it can't be reopened as a task. Members produce it one task at a time by typing this in each:

```
/export
```